**Matching keyword embeddings to a 1024-dimension index**

The Pinecone index in the Claude Cookbook's retrieval-augmented generation tutorial (published February 18, 2024, for claude-2.1, in Python) is sized at 1024 dimensions to hold embeddings from Voyage AI's voyage-2 model. When the notebook later searches that index with keywords Claude generated, it embeds them with that same model and marks them as queries. The call that does this is `vo.embed` with `model="voyage-2"` and `input_type="query"`.

```python
pc.create_index(
    index_name,
    dimension=1024,  # dimensionality of voyage-2 embeddings
    metric="dotproduct",
    spec=spec,
)

for keyword in keywords_list:
    query_embed = vo.embed([keyword], model="voyage-2", input_type="query")
```